**Q: I thought GDPR was one of the Claude Code Security Reviewer Action's default categories. Isn't it listed in the docs?**

It appears in the docs, but not as a default. The five default categories in `anthropics/claude-code-security-review` are Input Validation, Authentication & Authorization, Crypto & Secrets Management, Injection & Code Execution, and Data Exposure. "GDPR Compliance" is the documentation's example of a compliance-focused custom category, one that you add through the `custom-security-scan-instructions` input:

```
**GDPR Compliance:**
- Personal data processing without consent mechanisms
- Missing data retention limits
- Lack of data portability APIs
```

The example checks for three things: personal data processing without consent mechanisms, missing data retention limits, and a lack of data portability APIs.